A penetration tester, Ingrid, probes a Linux agent setup for gaps: ignored folders, unreadable folders, empty folders, repositories without hooks.

Anthropic Sandbox Runtime (srt) scans allowed write paths with `ripgrep` for always-protected locations. Ignore files (`.gitignore`, `.ignore`) hide nothing from that scan, and a directory of the user's own that it cannot read is denied whole.

Empty folders are a real gap. A dangerous directory other than a repository's hooks, such as `a/.vscode`, is seen only if it directly holds a file. Below the working directory, one that is empty or does not exist yet can be filled.

Missing hooks are covered. A repository with no `hooks` directory gets an empty file in its place while a command runs, which prevents installing a hook and also stops `git init` from being run again there.